**Matching exercise: six requirements, six TypeScript clients for Claude**

Anthropic's TypeScript SDK supports several cloud platforms through separate npm packages. For each requirement, name the package to pass to `npm install` and the client class that it provides.

1. A logistics app calls Amazon Bedrock's `InvokeModel` API.
2. A second service from that company targets Bedrock's `bedrock-mantle` endpoint.
3. A retailer reaches Claude through Microsoft Foundry.
4. A game studio uses Claude Models on Google Cloud in the offering that Google manages.
5. A publisher uses Claude Models on Google Cloud in the offering that Anthropic manages.
6. A startup builds on Claude Platform on AWS.

**Answer key**

1. `AnthropicBedrock`, from `@anthropic-ai/bedrock-sdk`. This client pairs with `InvokeModel` on the `bedrock-runtime` endpoint.
2. `AnthropicBedrockMantle`, which also comes from `@anthropic-ai/bedrock-sdk`. Items 1 and 2 need the same install and different classes.
3. `AnthropicFoundry`, after `npm install @anthropic-ai/foundry-sdk`.
4. `AnthropicVertex`, from `@anthropic-ai/vertex-sdk`. The package with "google-cloud" in its name is the tempting wrong answer.
5. `AnthropicGoogleCloud`, from `@anthropic-ai/google-cloud-sdk`. The client is in beta. The publisher supplies a workspace ID by passing `workspaceId` to the constructor or by setting `ANTHROPIC_GOOGLE_CLOUD_WORKSPACE_ID`.
6. `AnthropicAws`, from `@anthropic-ai/aws-sdk`, available in beta. The Bedrock package is not the one for this platform.

**Scoring note.** Full marks on items 5 and 6 require mentioning the beta status. If you missed item 1 or 2, memorize the pairing by endpoint name: the class that ends in `Mantle` is for `bedrock-mantle`, and the plain class is for `bedrock-runtime`.